The back-office screen for a chain of laundromats needs three controls beside the agent that writes a nightly machine-usage summary: stop for now, start again, and retire for good. The owner also wants a note in the team chat whenever someone presses one.

That agent runs as a scheduled deployment, the Claude Managed Agents feature (in beta) that starts agent sessions on a cron schedule. Each control maps to one Python SDK call:

```python
client.beta.deployments.pause(deployment.id)
client.beta.deployments.unpause(deployment.id)
client.beta.deployments.archive(deployment.id)
```

Archive is terminal, so that button deserves a confirmation step. For the chat note, the app needs no status-checking timer. Pausing, unpausing and archiving each emit a webhook event, found among the Deployment events, and the handler that receives the event can post the message.